**Does the Compliance API show anything when one of our Claude plugins gets changed?**

Yes. The activity feed of the Claude Compliance API, which you read with `GET /v1/compliance/activities`, has an activity type named `claude_plugin_updated`. It records that a plugin was updated. To tell which plugin it was, look at `plugin_id` and `plugin_name`. Both are optional strings that can also be null, so write your parser to cope with a record that has neither.

You can narrow the feed to these events with the `activity_types[]` query parameter:

```
GET /v1/compliance/activities?activity_types[]=claude_plugin_updated
```

That filter can't be combined with `exclude_activity_types[]` in the same request.